**Claude Code 2.1.139 additions compared by audience**

Version 2.1.139 of Claude Code, Anthropic's terminal-based coding agent, added features for four kinds of user.

| Audience | Addition | Effect |
|---|---|---|
| Hook authors | `args: string[]` (exec form) | The command is spawned directly without a shell, so path placeholders need no quoting. |
| Hook authors | `continueOnBlock` | When `true` on a `PostToolUse` hook, Claude receives the rejection reason and the turn continues. |
| Plugin users | `claude plugin details <name>` | It lists the component inventory and projected per-session token cost. |
| Plugin users | `claude plugin install <name>@<marketplace>` | It refreshes the marketplace and retries before calling a plugin not found. |
| Telemetry operators | Request headers | Subagent API requests carry `x-claude-code-agent-id` and `x-claude-code-parent-agent-id`. |
| Telemetry operators | OTEL attributes | `claude_code.llm_request` spans include `agent_id` and `parent_agent_id`. |
| Interactive users | `/scroll-speed` | It tunes mouse wheel scroll speed with a live preview. |
| Interactive users | Transcript view keys | `?` shows keyboard shortcuts, `{` and `}` move between user prompts, and `v` toggles the shortcut panel. |

Hooks are actions configured for events such as `PostToolUse`, and OTEL is short for OpenTelemetry. The two telemetry rows pair up: an agent identifier and a parent agent identifier appear as HTTP headers on the request and as attributes on the span.

One further addition applies only to VS Code. Pressing Cmd/Ctrl+Shift+T reopens the most recently closed session tab, and the behavior is configurable through `claudeCode.enableReopenClosedSessionShortcut`.